**I'm running the AI Fluency workshop for our staff and I worry they'll just sit and watch slides. What does the workbook actually have them do?**

The learner workbook in Claude Academy's AI Fluency for pK-12 Train the Trainer kit exists to make the workshop an activity for participants. It has four parts:

- a warm-up reflection
- the core 4D activities (4D refers to the 4D Framework that the workshop leads your colleagues through)
- a delegation matrix
- a commitment that closes the session

Your colleagues work through these parts themselves, so they reflect at the start, do the activities and the matrix, and finish by making a commitment.